Claude Ship can be enabled for an entire repository, which puts it to work across a team's pull requests automatically, with no need for developers to run the `/ship` command in Claude Code. Its parts are activated differently. An admin turns on Code Review and PR Steward for each repository. Claude Approvals starts once a connected repository has a policy file on its default branch, and an admin can turn it off.